**Message Threads: the list of what isn't supported**

Message threads (Claude Messages API beta, header `message-threads-2026-08-12`) keep a conversation on the server between requests, but they don't support:

- Message Batches
- token counting
- compaction
- context editing, apart from `clear_thinking_20251015` with `keep: "all"`
- organizations with HIPAA readiness enabled
- organizations with Inference hooks enabled

The first four depend on what a request does, while the last two depend on how the organization is set up.